Priya maintains a payments library, and she rewrote the file that decides who must sign off on pull requests. One line came back with a complaint. The other forty lines looked fine, so she planned to merge now and tidy that line next week.

That plan fails with Claude Approvals, the check on GitHub pull requests that reports who still has to approve. One refusal message makes the whole policy file unusable, including the parts that are correct. Every refusal therefore needs a fix.

When the pull request's own copy is at fault, the check is titled **This change breaks a policy file**, and the messages appear under **Policy files in this change** in the check's summary. Priya fixes the refused line of `.claude/approvals.yml` in that same pull request, and she treats any other refusal listed there as equally blocking.